**I raised a member's limit with `POST /v1/organizations/spend_limits`, but their increase request is still pending. I assumed setting the limit would close it.**

That call doesn't close it. In the Claude Enterprise Admin API (public beta, Enterprise plans with usage credits enabled), setting a spend limit directly does not transition a pending increase request. To resolve the request, call its approve endpoint:

```
POST /v1/organizations/spend_limit_increase_requests/{id}/approve
```

Approving writes the same per-user spend limit row that `POST /v1/organizations/spend_limits` writes, so one approve call both sets the member's override and resolves the request. Both endpoints need an Admin API key with the `write:spend_limits` scope. When a member has asked for more usage and you're saying yes through the API, use approve.